The maintainer of a small open-source library wants weekly reviews that build on each other, but he wonders what the very first week should start from, since nothing has been reviewed yet.

In the Python Claude Agent SDK, continuity comes from resuming a session, and the first session has to be created by a cold run. The Claude Cookbook recipe "Build a scheduled repository reviewer" leaves `resume` unset for that run: the value is `None` on a cold run and the persisted session id on a follow-up. The agent reads the whole repository and answers with the first-review schema.

```python
first = await run_review(
    repo=REPO_DIR,
    label="run-1",
    prompt=FIRST_PROMPT,
    schema=FIRST_REVIEW_SCHEMA,
    max_turns=FIRST_RUN_MAX_TURNS,
)
```

`run_review` is the recipe's runner around `query()`. The run ends with a verdict, a set of finding ids and a `session_id`. He keeps `first.session_id`, because the next scheduled run resumes it.